**Q: We've got a .NET Framework solution with several projects in it. I figured the C# LSP plugin for Claude Code only handles .NET Core, so we're out of luck?**

That belief is mistaken. The C# LSP plugin supports .NET Framework as well as .NET Core, and it also supports multi-project solutions, meaning solutions that contain more than one project. A .NET Framework solution with several projects therefore matches what the plugin's listing in the Claude plugin marketplace says it supports. The plugin's setup requirements still apply: it needs the csharp-ls language server installed in addition to the plugin, and it requires .NET SDK 6.0 or later.